Microsoft Purview labels can decide which Outlook email and which OneDrive and SharePoint files Claude Desktop's built-in Microsoft 365 connector blocks. In a third-party (3P) deployment, an administrator lists the labels on the Microsoft 365 entry of `managedMcpServers`, under `sensitivityLabels`, which entered the configuration reference with v5.11492.0 on 2026-11-12. A device on a version older than 5.1231.0 either blocks files alone or blocks nothing, so the app update should come before the setting.